**Getting the reason a fallback credit token wasn't redeemed**

A developer who wants to know why a credit token isn't being redeemed can have the Claude API report it in a response field called `reason`. The token comes from a refusal and, in the `fallback-credit-2026-07-01` beta, saves paying for caching twice when the request is retried on another model. The check costs money, since the API bills the request used for it. To run it, make a test call that sends the token with this setting:

```text
mode: "best_effort"
```